A Java class that declares a variable for a streamed Claude API response needs an import that reaches past the top level of the SDK's core package. Under `com.anthropic.core`, the Java SDK has a subpackage called `http`, and the stream type is defined there. Joining the pieces gives the name to import, `com.anthropic.core.http.StreamResponse`, shown here next to a type from the core package itself.

```java
import com.anthropic.core.JsonValue;
import com.anthropic.core.http.StreamResponse;
```